A cookbook publisher's app treats every agent response as an answer to something the editor typed. It breaks when the agent speaks after a helper agent finishes testing unit conversions, with no editor input at all.

In a Claude Managed Agents session with async tools (beta, header `managed-agents-2026-04-01`), a message has two possible origins. It comes from you, or from inside the session: a subagent's reply, a follow-up from the primary thread, or the notice that a workflow run ended. An arriving message of either kind ends the agent's wait, and here the helper's reply did so.

Messages don't map one-to-one to turns either. A turn lasts until none of the agent's scripts is open, unless a stop ends it, and a message that the agent reads before then continues the same turn. The app shouldn't pair each response with an editor message.